Searching product documentation and ranking clinical trial sites are the two jobs covered by one plugin in the Claude marketplace on claude.com. The documentation tools go by the name Platform Help, and the site tools are called Predictive Site Ranking. Both sets come from Medidata's MCP, and the plugin appears in the marketplace under the name Medidata.